**A member has a cap that nobody set on him personally. How can I tell where it's coming from?**

Read `source` on his row from the Claude API's List Effective Spend Limits endpoint (`GET /v1/organizations/spend_limits/effective`, beta, Claude Enterprise organizations only). It names the scope from which his effective limit was inherited.

`source` and the neighboring `scope` field are both scope objects, identified by `type`. There are seven types, five of which carry an extra field:

- `user`, with `user_id`
- `seat_tier`, with `seat_tier`
- `rbac_group`, with `rbac_group_id`
- `organization_service`, with `service`
- `workspace`, with `workspace_id`
- `organization`
- `usage_tier`

If his `source` has type `rbac_group`, for instance, `rbac_group_id` tells you which group supplied the limit.